**Online Safety Contacts: support for Claude's web search**

Online Safety Contacts is the Claude Help Center page to visit for questions or support concerning web search, the feature that lets Claude look up current information on the internet in the Claude apps. Its address is https://support.claude.com/en/articles/11174660-online-safety-contacts. Content removal requests go elsewhere, to the page titled "Report, block, and remove content from Claude".